**What `await mcp.notification()` means in a Claude Code channel**

`await mcp.notification()` resolves at the moment the message is written to the transport. It does not wait until Claude has processed the event, because Claude Code sends no acknowledgment for channel notifications. A channel is an MCP server that pushes events into a Claude Code session over stdio, and it is a research preview feature. In the TypeScript below, `mcp` is the channel's `Server` instance.

```ts
await mcp.notification({
  method: 'notifications/claude/channel',
  params: { content: 'build failed on main' },
})
// Written to the transport; Claude may not have processed it yet
```